**The "Share projects" admin control in Claude**

"Share projects" is the setting Owners on Claude Team and Enterprise plans use to control sharing of classic projects. Owners can turn project sharing off for the organization, and on Enterprise plans they can turn it off for specific roles. Turning off "Share projects" also turns off "Public projects". While sharing is off, users can't share projects with new users or groups, but people and groups already added keep their access.